The quick setup is the 2-minute option in the cold-start interview that configures the ip-legal plugin in anthropics/claude-for-legal. It captures the user's role, practice setting and jurisdiction, along with the IP areas the user actually works in: trademark, patent, copyright, trade secret or OSS (open source software). For enforcement posture, approval thresholds and brand watch, it supplies working defaults in place of the user's own positions.